Scattered volunteer spreadsheets can be replaced by one Excel workbook in which formulas total figures automatically, visual indicators show status and filtered views make reporting easy. Claude builds such a workbook in Claude Academy's use case "Create a volunteer management system". Monthly logs with auto-calculations live in Hours Tracking, conditionally formatted certification status in Training Tracker, summary metrics and charts in Impact Dashboard, dropdown lists and lookup tables in Reference Data, and contact info and roles in Volunteer Directory. These five interconnected tabs make up the Volunteer Tracking System.